**Why a non-static inner class fails as a Claude tool in Java**

A non-static inner class cannot serve as a tool class for Claude API tool use with the Anthropic Java SDK, because tool inputs have to be deserialized into an instance and the deserializer is unable to create one. Either move the class to the top level or mark it `static`.

```java
@JsonClassDescription("Get the weather in a given location")
static class GetWeather {
    public String location;
}
```

The deserializer behind this limit is the Jackson Databind library, `com.fasterxml.jackson.databind`.